**Teammates keep asking how I got Claude Code to do something. I normally explain my thinking and send a docs link. Is there a better way?**

Send them the prompt you actually used. According to the Claude Code champion kit, Anthropic's guide for team advocates, people learn more by running that prompt on their own problem than by reading a description. If someone asks how you found a race condition, reply with your wording, such as "The test in @tests/scheduler.test.ts is flaky — figure out why," and suggest they try it on their test. Likewise, name the feature that unblocks them. "Try plan mode—press Shift+Tab until you see it" helps more in the moment than a documentation link, and they can look for more depth later.